**I didn't open the Claude app on my iPhone for a while, and now my widget says "Update in Claude." What happened?**

After about seven days without the Claude app, a custom widget can stop getting new content and show that message. Open the app at least once a week if the widget uses a connected app, Claude, or your location, or gets its content from a scheduled task or a chat. A widget stops reading your location after seven days. A scheduled task doesn't stop that way: it keeps running until you delete it. Custom widgets in Claude for iOS are in beta on Pro, Max, and Ultra.